`calls`, in Anthropic's Python loop for the beta browser toolset without the tool runner, is the list of response blocks that the driver `browser` has to answer. A block qualifies when its `type` is `"tool_use"` and its `toolset_name` equals the driver's. An empty list means that Claude made no call to this toolset in the turn, and the loop exits.

```python
calls = [
    block
    for block in response.content
    if block.type == "tool_use" and block.toolset_name == browser.toolset_name
]
if not calls:
    break
```